Custom UI mode in the Zoom Windows Meeting SDK, identified by `ENABLE_CUSTOMIZED_UI_FLAG`, requires an app to implement the Custom UI event interfaces. The partner-built Zoom plugin's guide, written for SDK v6.7.2.26830, lists four such interfaces and counts their methods as follows: `ICustomizedUIMgrEvent` has 3, `ICustomizedVideoContainerEvent` has 6, `ICustomizedShareRenderEvent` has 3 and `ICustomizedImmersiveContainerEvent` has 1. Together they come to 13 Custom UI methods.